# How to Install Agent Approval Check

Agent Approval Check, from the anthropics/claude-code-action repository, holds pull requests with AI-agent commits until enough humans approve them.

**1. Add the workflow.** Copy `examples/agent-approval-check.yml` into `.github/workflows/`:

```yaml
name: agent-approval-check
on:
  pull_request_target:
    types: [opened, synchronize, reopened, ready_for_review]
  issue_comment:
    types: [created]
permissions:
  contents: read
  pull-requests: write
  statuses: write
jobs:
  check:
    if: github.event_name != 'issue_comment' || github.event.issue.pull_request
    runs-on: ubuntu-latest
    steps:
      - uses: anthropics/claude-code-action/agent-approval-check@main
        with:
          required_approvals: 2
          agent_emails: noreply@anthropic.com
          agent_logins: claude[bot],claude-code[bot]
```

**2. Review the inputs.** The three values under `with:` match the defaults. `required_approvals` is the number of distinct human approvals needed, `agent_emails` lists committer emails that mark a commit as agent-authored, and `agent_logins` lists logins treated as agents whether they author the PR or approve it. A further input, `excluded_approvers`, names logins whose approvals never count and starts empty. The `github_token` input defaults to `${{ github.token }}` and needs `statuses:write` and `pull-requests:write`.

**3. Make the status required.** On the protected branch, add `agent-approval-check` to the required status checks. The action posts a commit status of that name, `pending` while approvals fall short and `success` when they reach `required_approvals`, and GitHub won't merge until it turns green. A sticky comment on the PR tells reviewers what remains.

**4. Keep native branch protection on.** The action is designed to work alongside GitHub's own branch protection and is not a substitute for it. On the same branch, require at least 1 approving review from someone with write access, and enable **Dismiss stale pull request approvals when new commits are pushed**.